**I do the books for a small shop and we're working on contractor payments for 1099s. Our ledger connector is down. I figure the P&L export is all Claude will want from the ledger, right?**

Not for the year-end path. In Anthropic's small-business plugin, the tax-season-organizer skill's CSV fallback names additional ledger exports for year-end mode, the mode that deals with contractor payments. From Xero, the export to request is either Xero's 1099 report or a Payable Invoice Summary by contact. From Zoho Books, it is the Payments Made report by vendor. The grouping differs by product: the Xero summary is by contact and the Zoho Books report is by vendor. The skill tells Claude to ask for these when a connector is unavailable, and they are listed alongside the P&L export in the ledger step.